**The four phases of a Claude for nonprofits rollout**

The Claude for nonprofits partnership success guide for admins, published on Claude Academy, organizes the launch and scaling of Claude at an organization into four phases. Phase 1, Foundation, handles technical setup and access. Phase 2, Activation, covers first users and early wins. Phase 3, Acceleration, deals with scaling and integration. Phase 4, Expansion, turns to advanced use cases and impact. The framework is flexible and self-paced, so each team moves through the phases at whatever speed works for it.